A project created from the working folder keeps the design system source attached in Claude Cowork. The working folder is the folder on the user's machine that holds the production screenshots, pull request diffs, tokens file and component inventory that Claude reads during a design system drift review. Creating a project from it is suggested for teams that run design QA regularly.